Export to standard Excel with live formulas, along with versioning, is what one Claude marketplace listing states about the financial models its plugin produces. The models in question are budgets, forecasts, business plans and cash flow plans that an agent builds and maintains. The listing making these claims, at claude.com/marketplace/plugins/layerz, belongs to the plugin named Layerz: Financial Models.